**Troubleshooting: the workspace header in the Claude C# SDK**

*Symptom 1: `ANTHROPIC_WORKSPACE_ID` is set, but requests carry no workspace header.*

For a client that authenticates with an API key, that variable produces no header. The `anthropic-workspace-id` header has to be supplied in code through `ExtraHeaders`, a dictionary of header names and values.

*Symptom 2: the build fails on `new AnthropicClient { ExtraHeaders = ... }`.*

That object initializer is not valid for `AnthropicClient`. `ExtraHeaders` belongs to `ClientOptions`, and the options object is handed to the client's constructor. From then on, each request made by that client includes the header.

```csharp
using System.Collections.Generic;
using Anthropic;
using Anthropic.Core;

AnthropicClient client = new(new ClientOptions
{
    ExtraHeaders = new Dictionary<string, string> { ["anthropic-workspace-id"] = "wrkspc_..." },
});
```

The program includes `using Anthropic.Core;` alongside `using Anthropic;`.

*Symptom 3: after a call to `WithOptions`, requests still use the old header value.*

`WithOptions` returns a copy and does not modify the client it was called on. If the return value is discarded, or requests continue to go through the original variable, nothing changes. Keep the copy and send through it:

```csharp
var otherWorkspace = client.WithOptions(options => options with
{
    ExtraHeaders = new Dictionary<string, string> { ["anthropic-workspace-id"] = "wrkspc_other" },
});
```

Calls such as `otherWorkspace.Messages.Create(...)` now send `wrkspc_other`, while calls on `client` continue to send the value given at construction.